**The persistent workflow is one-way (MCP SEP-2322)**

The persistent workflow in Model Context Protocol SEP-2322 (Multi Round-Trip Requests, Final, created 2026-02-03) handles a tool call through Tasks, and a tool cannot leave it for the ephemeral workflow, where the server keeps no state. Returning a task commits the tool to storing server-side state for the task's whole duration. From then on, every interaction must be performed with the Tasks API. The reverse move, ephemeral to persistent, is allowed. The SEP reflects the design at acceptance; the current specification is authoritative.